**Q: I know the Claude Messages API well and need a smoke test for Google Cloud, Google managed. What does a compact curl call look like?**

Follow this pattern, with `$ANTHROPIC_VERTEX_PROJECT_ID` set to your project ID:

```bash
curl https://aiplatform.googleapis.com/v1/projects/$ANTHROPIC_VERTEX_PROJECT_ID/locations/global/publishers/anthropic/models/claude-opus-5-5:rawPredict \
    -H 'Content-Type: application/json' \
    -H "Authorization: Bearer $(gcloud auth application-default print-access-token)" \
    --max-time 600 \
    -d '{"anthropic_version": "2026-10-21", "max_tokens": 1024, "messages": [{"content": "Hello, world", "role": "user"}]}'
```

Three details are worth checking in a Google managed call to Claude. The model, `claude-opus-5-5`, sits in the URL before `:rawPredict` rather than in the body. The API version is the body field `anthropic_version` rather than a header. Authentication is a bearer token printed by gcloud from application-default credentials.